A computational biologist has finished a protein binder run on a single workstation and now wants to spread the GPU work across her institute's shared cluster. She has an ordinary user account and wonders what to request from the cluster team.

In the Binder Gauntlet guide from Anthropic's `anthropics/life-sciences` repository, scaling out to a cluster is called Route B. It needs one of two things. The first is a Kubernetes namespace with a GPU node pool, in which she can create Jobs, Pods and a PersistentVolumeClaim. The second is a Slurm partition with GPUs.

She does not need cluster-admin rights. The file `cluster/README.md` in the skill's folder gives the exact requirements. The guide notes that Route B is documented but has not yet been run on a customer's own cluster.